**Forwarding ambiguous request paths through srt instead of refusing them**

Letting an ambiguous target through the Anthropic Sandbox Runtime (srt) proxy carries risk either way. Sending the normalised form breaks a signature that covers the path, and an object store where `a/../b` is a key would act on a resource the client did not name; that mode is `"normalize"`. Sending the original spelling makes the caller responsible for a `filterRequest` that holds under every upstream reading, as `/public/../admin` becomes `/admin` where it is resolved; that mode is `"asSpelled"`, which requires Node, or Bun 1.4 or later, since older Bun resolves dot segments when sending. Both are values of `network.ambiguousRequestTarget`, whose default is `"refuse"`.